The canvas-design skill, which Anthropic publishes in its anthropics/skills repository for making posters, art and other static pieces, sets a rule about originality in its own description. Claude is told to create original visual designs and never to copy the work of existing artists. The reason given for the rule is to avoid copyright violations.